A birdwatching journal stores sightings through an existing Python function. Its developer wants users to say "three herons at the reservoir" and have Claude record it, and has so far pasted the function's name into the prompt.

The proper step is defining a tool. That work has three sides: specifying the tool's schema, writing an effective description, and controlling when Claude calls the tool. With the Python SDK's tool runner, in beta on every model, the `@beta_tool` decorator defines a tool with type hints and a docstring:

```python
@beta_tool
def log_sighting(species: str, count: int, place: str) -> str:
    """Record a bird sighting: the species, how many, and where."""
    return f"Saved {count} {species} at {place}"
```

The function then goes in the `tools` list passed to `client.beta.messages.tool_runner`. The returned string becomes a single text content block. With the async client, the developer uses `@beta_async_tool` and `async def`.